**I maintain a Java backend with a small Go service and some C++ bindings. Which compiler and toolchain versions would a Managed Agents cloud sandbox give my agent?**

Each of your three languages is pre-installed. Alongside Python, Node.js and Ruby, cloud sandboxes in Claude Managed Agents (beta) include:

| Language | Version | Package or build tools |
| --- | --- | --- |
| Java | OpenJDK 21 | Maven, Gradle |
| Go | 1.27 | Go modules |
| C/C++ | GCC 13 and Clang | make, CMake, Ninja |
| Rust | Stable toolchain (rustup) | Cargo |
| PHP | 8.3 | Composer |

Compare OpenJDK 21, Go 1.27 and GCC 13 with what your project expects. Rust is provided as the stable toolchain through rustup. The table covers `cloud` environments only, not self-hosted sandboxes.